`workflows.predefined_agents` and `workflows.inline_agents` together determine which agents a dynamic workflow can run in Claude Managed Agents (beta). The first names agents created earlier, at most 20, using the same entry forms as `subagents.predefined_agents`. The second, enabled by default, lets the workflow (a program that runs many agents in phases) define agents of its own. The roster, meaning the `subagents.predefined_agents` list used for direct delegation, supplies no agents to a workflow. Both members belong to the `multiagent_20261001` type, which Amazon Bedrock does not offer.